**Added a domain to our allowlist mid-task and Cowork still can't reach it. Bug?**

That's expected behavior. Claude Cowork applies network settings at the moment a session is created. Edits made while a conversation is active, whether you add domains to the allowlist or switch the network access mode, don't carry into that session. Start a new conversation and it will use the updated settings. On Team and Enterprise plans, the network access settings are found in **Organization settings > Capabilities** under **Code execution**.